Fast mode carries a higher rate than standard requests, yet a Claude apps gateway meters both kinds identically once a contracted-rate row covers the model on that upstream. Web search behaves differently, keeping its list price of $0.01 per request, scaled only by the `multiplier`. The row that overrides the fast mode rate and leaves web search alone is an entry under `pricing.overrides` in `gateway.yaml`.